Midway through a test, a marina operator's developer has two unwelcome numbers on screen: a `401` from before the harbour master signed in, and a `500` from the moment he asked Claude about free berths. Which one needs work?

The second. The berth-booking MCP server is behind an MCP tunnel in Claude Enterprise on Docker Compose, where `mcp-proxy`, the tunnel stack's proxy, logs the server's response as `status` on each `request completed` line. A `401` before the member's sign-in is normal and needs no fix.

The tool call itself is judged differently. It should show `200` or `202` at the time of the request. Any other status for the call, such as this `500`, means that the developer has to find where the request failed. She confirms that she is reading the right line by matching `request_host` to the connector's hostname.